The HR summary produced under the internal-investigation skill of Anthropic's employment-legal plugin (claude-for-legal repository) has a defined list of exclusions. The skill tells Claude to leave out privilege analysis, credibility methodology, legal exposure assessment and attorney mental impressions. It also tells Claude to omit investigation log entry IDs and document citations, because those stay in the investigation memo.